Government contracting work in four areas, namely research, capture, pricing and proposals, is covered by a plugin that can be added to Claude from the marketplace on claude.com. The workflows for these areas use the GovTribe MCP server, where MCP means Model Context Protocol. The plugin carries the same name as that server and is listed simply as GovTribe.